**I found the user OAuth MySQL example in the Zoom plugin for Claude. Does it include working code I can copy for a MySQL-backed OAuth setup?**

No. The page `skills/oauth/examples/user-oauth-mysql.md`, in the partner-built Zoom plugin in Anthropic's knowledge-work-plugins GitHub repository, is titled "User Oauth Mysql" but holds no implementation of its own. For implementation details it sends you to `concepts/oauth-flows.md` in the same oauth skill and to Zoom's official samples.

It lists four official sample repositories on GitHub:

- https://github.com/zoom/oauth-sample-app
- https://github.com/zoom/server-to-server-oauth-token
- https://github.com/zoom/server-to-server-oauth-starter-api
- https://github.com/zoom/user-level-oauth-starter

The page gives only these links, without describing what each repository contains or saying which of them, if any, uses MySQL.